**Full reach and limited reach: a textbook view of file security**

A useful exercise for any storage system is to list every path that leads to all of the data. For the Files API on a self-hosted Claude Managed Agents server (in preview, and off until the operator provides a file store), two such paths are intended and one is accidental.

The intended paths are the administrators and the server API key. Both reach every file, so a program that holds the server API key has an administrator's view of uploads and agent outputs.

People with the `developer` or `user` role have a smaller view, made of two sets: the files that they uploaded themselves, and the files of the sessions that they can read. A deployment may also run its own authorization service. In that case the service needs rules for the file actions, whose names begin with `file:`. Two examples are `file:get` and `file:attach`.

The accidental path arises on Docker Compose when the store is a bucket. If the bucket is reached through the host's cloud role, code that runs in a session could take that role and reach every file. The remedy is to pass the server its own credential for the bucket and leave the host's role out of it.

**Review question.** A session started by someone with the `user` role runs code on a Docker Compose deployment whose bucket relies on the host's cloud role. How far could that code reach?

*Answer:* to every file, by taking the host's role.